The `config-guide` skill in Anthropic's claude-tag-troubleshoot plugin for Claude Code recommends a verification step after any @Claude configuration change. The user should ask Claude, in a new thread, to run the `debug-plugins` skill and confirm what actually loaded inside the container. `debug-plugins` belongs to the same plugin and is an in-container diagnostic that determines which configured plugins and skills loaded, which failed, and why.